A Windows user who sees no alert from Claude Code should look behind the terminal window, because the alert is a dialog box and not a corner notification. Testing the command directly in PowerShell is the first check. Under WSL there is one more requirement: Windows interop has to make `powershell.exe` reachable on the `PATH`. The dialog comes from this command, run by the `Notification` hook:

```
powershell.exe -Command "[System.Reflection.Assembly]::LoadWithPartialName('System.Windows.Forms'); [System.Windows.Forms.MessageBox]::Show('Claude Code needs your attention', 'Claude Code')"
```